**I expected the API response to enumerate everything my harness changed in the history. Am I missing a field?**

No field is missing. When several edits to the prefix (`system`, `tools` and earlier messages) invalidate thinking blocks on one request, the Claude API reports only the earliest. On preserved-thinking models such as Claude Haiku 5.5, the diagnosis header names the cause of the first failing block, and the kind says `multiple`.

For the full set, run `prefix_diff.py`, the migration workflow's request-comparison script, on the pair of requests where the conversation first broke. It prints one line per edit. On cloud platforms such as Amazon Bedrock, Google Cloud and Microsoft Foundry, the platform decides whether the diagnosis header is forwarded on a 200, so you may not see it there.